Expense claims pile up on an office manager's desk every month. She would like an agent to process them while a person stays involved in approval, and she asks her company's developer for a working example of that arrangement.

He points to `CMA_gate_human_in_the_loop.ipynb`, a notebook in the anthropics/claude-cookbooks repository for Claude Managed Agents, Anthropic's hosted runtime for stateful, tool-using agents. It builds human-in-the-loop expense approval around two custom tools, `decide()` and `escalate()`.

The notebook covers three mechanics that he will need: the custom-tool round-trip pattern, the `requires_action` idle bounce, and parallel-tool-call dedupe. One practical detail follows from the second. The shared helper `utilities.stream_until_end_turn` doesn't cover `requires_action`, so this notebook keeps its streaming event loop inline and handles those bounces in addition to `end_turn`.